**How do I create the Entra app for Claude Desktop's LLM gateway sign-in, and do I generate a client secret for it?**

You don't need a client secret, and you don't need any additional API permissions. In the Microsoft Entra admin center at `https://entra.microsoft.com` (GCC High and DoD tenants use `https://entra.microsoft.us`), go to **Identity > Applications > App registrations** and select **New registration**. Give it a name such as `Claude Desktop gateway`, choose **Accounts in this organizational directory only**, and select **Register**.

The overview page then shows two values to copy: the **Application (client) ID** and the **Directory (tenant) ID**. You will use them in your gateway's token validation and in Claude Desktop's configuration. The registration also needs the redirect URI `http://127.0.0.1/callback`, added under the **Mobile and desktop applications** platform in the **Authentication** blade.